**Curious what the setup component actually puts on disk in a Docker Compose MCP tunnel install. Which directory does it touch?**

For a Claude Enterprise MCP tunnel on Docker Compose, setup writes to `data/`. Two things go there: setup's certificate authority (CA) and the server certificate for the proxy. When `data/` already contains a CA, setup keeps that one.

This is why you shouldn't clear `data/` before another setup run: the directory can hold a CA that's already on the tunnel. Run setup from the install's deployment directory and only on the first host, because on an added host it can add a second CA to the tunnel and replace that host's certificate. For research preview tunnels, these repair instructions start applying at release 3.0.0.